A city transit agency runs two rider-help assistants that both shorten long chats with summaries from Claude. A reviewer notices that one deletes old messages in its own code and the other never does, and asks which is wrong.

Both can be right, because the Claude API's two kinds of compaction divide the work in opposite ways. In threshold compaction, the summary block is positioned after the messages it covers, and the API itself discards those messages. In on-demand compaction, a beta that uses the `compact-2026-09-04` header and `compaction={"type": "summarize"}`, the `compaction` block opens `messages`, and removing exactly the summarized messages is the application's job.

Code copied from the threshold assistant would break the on-demand one: old messages left ahead of the block produce a 400 error, `compaction_block_misplaced`. The reviewer should first confirm which kind each service uses.